A conference organizer named Tom is preparing banners for a developer meetup and wants to use the Model Context Protocol (MCP) name correctly. He searches for the body behind the project and its rules on trademarks.

The project is established as "Model Context Protocol a Series of LF Projects, LLC". Policies that apply to MCP and to its participants, trademark usage guidelines among them, are published at https://www.lfprojects.org/policies/, so that is the address Tom should read before printing anything.

LF Projects, LLC has a second function that Tom's keynote speaker mentions in a slide on how MCP is run. When a change to MCP governance is approved under the project's governance document, that approval alone is not sufficient. LF Projects, LLC must approve the change as well.